**Q: I use a mod that draws its own pane in Claude Code. Which keybinding contexts apply there, and to the band above the prompt?**

Five contexts in Claude Code's `~/.claude/keybindings.json` depend on what has keyboard focus:

| Context | What has keyboard focus |
| :- | :- |
| `AbovePrompt` | The band above the prompt, or a button in it |
| `AbovePromptInput` | An input field in the band or in a mod's pane |
| `AbovePromptSelect` | A select in the band or in a mod's pane |
| `Pane` | A pane drawn by a mod |
| `PaneField` | An input field or select in a mod's pane |

Despite their names, `AbovePromptInput` and `AbovePromptSelect` also cover input fields and selects inside a mod's pane. `Pane` and `PaneField` describe mod panes only.